**Following an organization's Claude cost over time**

For cost in USD viewed over time, across a chosen date range, the beta organization Analytics API on the Claude platform offers an endpoint that carries the Legacy label. The call is a GET on the path ending in `cost_report`:

```
GET /v1/organizations/analytics/cost_report
```

The figures are US dollars, not token counts. In Anthropic's API reference, this request appears under the title Get Cost Over Time.